**A query result that felt small at turn 2 and heavy at turn 40**

An analytics agent sent a wide query result early on and now wants that space back. Shortening it in the client's copy would alter history that preserved thinking verifies on the Claude API (Opus 5.5+, Claude Mythos 5.2 and other supporting models), so the reasoning produced after it would be invalidated. Space can still be recovered without an edit by letting the server do it, with compaction or with context editing that clears tool results or thinking. The client's own chance came before the first request: that step is sizing at ingestion, and it covers documents and images too.